"About 4,500" and "about 6,600" input tokens are approximations, and a developer tracking Claude API spending often needs something firmer. After a call that declares `computer_toolset_20260801` for computer use or `browser_toolset_20260801` for browser use, the precise number for that request is in the response's `usage`. To see a projected number before paying for the call, pass the request to the token counting endpoint, which returns an estimate.